**We have lots of Managed Agents sessions going, and a workflow thread just stopped with an error message that mentions a rate limit. Should I tell the agent to continue right away?**

Give it a minute first. The Claude Managed Agents server caps how much all of your organization's sessions together do each minute. A thread of a workflow run (the execution of an agent-written multi-agent program; dynamic workflows are in beta) that meets this cap stops, and its own stream gets a `session.error` whose message names a rate limit. Wait a minute, then ask the agent to continue.

Sessions with async tools behave differently: there, the server retries a tool call that meets this limit instead.